**Lecture notes: spending tokens on Claude Sonnet 5.6**

**1. The setting.** Claude Sonnet 5.6 has five effort levels, chosen in a Messages API request through `output_config.effort`. The Java and PHP name is `outputConfig.effort`, and the C# and Go name is `OutputConfig.Effort`.

**2. The starting point.** Most code begins at `medium`, the default. An application that ran without thinking on its previous model begins at `low`.

**3. Why measurement is needed.** A level's name doesn't guarantee a fixed amount of thinking from one model to the next. The comparison that counts is quality against cost on your own tasks, across several levels.

**4. The order of trials.** Leave `max` for the end. On Claude Sonnet 5.6 it can consume many more tokens and produce no better result. It can also run into `max_tokens`, the output limit (`maxTokens` in Java and PHP, `MaxTokens` in C# and Go), and return no text.

**5. Conversations of uneven difficulty.** Imagine a project assistant that handles short status questions and is then asked for a full migration plan. Per-message effort lets the application change the level at that point, partway through the conversation. The feature is in beta on supported platforms.

**6. A prompt matter in the same example.** The plan may need dates. Given a task, Claude Sonnet 5.6 usually estimates time on the assumption that it performs the work itself. The prompt should request a timeline and name the workers:

```text
Plan the database migration and include a timeline.
Two of our engineers will carry out the work.
```